If a project owner has a thread connected to their computer, that thread's session can stop the whole project from being deleted. It is one example of a session that blocks the delete in claude.ai's new projects experience. The refusal is total, so the project and its content are left untouched. A Claude Enterprise organization sees this as a 409 Conflict response from Delete project in the Compliance API.